An extra day may pass between getting access to Enterprise Frontier Safeguards (EFS) on Claude Platform and being able to use a customer-managed key. Using such a key is optional. A company that wants to use its own key or a customer's holds off on key registration and workspace creation during that time, and turns to its account team or support if a day goes by with no change. It watches the Claude Console's Data retention page, with **Organization** selected, for **Encryption keys** to show up.